**Q: To save money, should my retry code delete Claude Opus 5.6's thinking blocks before resending a refused conversation to a different model?**

Leave them in and send the full history. The API drops any thinking block that the receiving model can't read, and it doesn't bill you for the dropped blocks, so deleting them saves nothing.

Be aware of what the other model gets, though. Reasoning from Claude Opus 5.6 doesn't carry over to any other model, and that holds for a refusal fallback (retrying a declined request on another model) just as it does for a rollback. The fallback model continues without that reasoning.

Keeping the blocks in your history pays off later: if the conversation switches back to Claude Opus 5.6, the model reads its own thinking blocks again.